**Q: I expected `repositories().list()` and `repositories().delete()` on a Claude Tag bundle, since credentials have them. How do repos work in the Rust client?**

Repositories follow a different shape from credentials. In the Anthropic Rust SDK, the beta resource `client.beta().organization().claude_tag().bundles().repositories()` has only `retrieve(RepositoryRetrieveParams)` and `update(RepositoryUpdateParams)`. The first is a `GET` and the second a `POST`, both on `/v1/organizations/claude_tag/bundles/{bundle_id}/repositories`. That path identifies the bundle only and carries no ID for an individual repository. Both calls return `BetaClaudeTagBundleRepositories`, so use `retrieve` where you expected `list`, and `update` to make changes.

```rust
// params: RepositoryUpdateParams
client.beta().organization().claude_tag().bundles().repositories().update(params).await
```